`no_violation` is the `determination` value that clears a Safety Case, an investigation request from Anthropic in Enterprise Frontier Safeguards (beta). In a response file with this value, leave `policy_categories` out or send an empty list. Three other fields remain required: `schema_version` as the number `1`, `case_id`, and `submitted_at` as an ISO 8601 time with an offset, such as `Z`.

```json
{
  "schema_version": 1,
  "case_id": "rvc_01Hq3Zt8KpWv5NcR2yLbXs7D",
  "submitted_at": "2026-11-25T16:02:10Z",
  "determination": "no_violation"
}
```